**Q: My report has paragraphs and a bunch of tables. What does Anthropic's PDF skill use to get both out?**

The `pdf` skill in the anthropics/skills repository uses pdfplumber, its library for text and table extraction. A file is opened with `with pdfplumber.open("document.pdf") as pdf:`, and its pages are in `pdf.pages`. On each page, `page.extract_text()` extracts the text with layout, while `page.extract_tables()` returns that page's tables, each of which can be iterated row by row.

```python
import pdfplumber

with pdfplumber.open("document.pdf") as pdf:
    for page in pdf.pages:
        text = page.extract_text()
        print(text)

with pdfplumber.open("document.pdf") as pdf:
    for i, page in enumerate(pdf.pages):
        tables = page.extract_tables()
        for j, table in enumerate(tables):
            print(f"Table {j+1} on page {i+1}:")
            for row in table:
                print(row)
```